`timeout_error` is the exception for a Claude API request that has Resumable Messages (beta) enabled. The request ends in that response only if it has no new output or the API can't stop it cleanly. Otherwise, reaching the server timeout, the time the API works on one request, yields a 200 response with `stop_reason: "server_timeout"`, sometimes before the configured value. When that response has a resumption token, it is resumed like a `max_tokens` stop.